Version `2023-06-01` is what some endpoints of Anthropic's Compliance API fall back to when a request carries no `anthropic-version` header at all. That fallback is not universal. The other endpoints refuse a request without the header and return a 400 `invalid_request_error`. Because the outcome depends on which endpoint you call, include the header every time, set to an available version such as `2026-10-21`, and one piece of code will work on every endpoint.